Amara schedules shifts for a call centre and pulls login times from the company warehouse. One cell reads `"1616173619.000000000 1500"`, another `"18262"`, and neither looks like a moment in time.

The snowflake-api skill's reference in Anthropic's claude-tag-plugins repository gives the encodings used in Snowflake SQL API v2 results. A `date` is integer days since epoch as a string, as in `"18262"`. Values of `timestamp_ltz` and `timestamp_ntz` are seconds since epoch, and `time` is seconds since midnight, all with 9 decimal places, as in `"82919.000000000"`.

A `timestamp_tz` value has the same seconds, followed by a space and an encoded timezone offset. Subtracting 1440 gives the offset in minutes:

```
"1616173619.000000000 1500"  →  1500 - 1440 = 60  →  +0100
```

Amara splits the cell at the space and applies the 60-minute offset.